**Briefing: "Claude in Microsoft Foundry: Tool Integrations in Practice"**

*What it is.* "Claude in Microsoft Foundry: Tool Integrations in Practice" is a webinar offered on demand on claude.com. It starts from the premise that "a single well-crafted prompt only gets an agent so far," and it shows how to take agents further with the tool integrations available for Claude in Microsoft Foundry hosted on Azure. Workflows are built from scratch during the session, with attention to the setup choices that matter most and how to get them right from the start.

*Format.* One listing of the webinar was a pre-recorded event, a rebroadcast of the session held on 3 September. The presentation in that listing was a recording, while the chat was live: Anthropic team members were to be there to answer viewers' questions. The featured speakers were Amanda Wong of Applied AI at Anthropic and Haoran Cheng, a Product Manager at Microsoft.

*Tools covered.* The session explains how five tools work on Claude in Microsoft Foundry hosted on Azure:

- tool search, which an agent uses to pick the right tool
- the MCP connector, through which an agent calls an external tool
- web search
- web fetch
- structured outputs, which shape the result that an agent returns

*Verification.* Alongside the explanation of how the five tools work, the webinar covers how viewers can confirm that their own setup is correct.